**Picking where in Slack to ask Claude**

Two questions settle where a request to Claude belongs in Slack: who should see the outcome, and whose tools should do the work. Checking a team's launch checklist is shared work and fits a channel. Prep notes for your own meetings are personal and fit a one-to-one DM. A rollout checklist drafted with a few colleagues fits a group DM, which spares you from making a new channel. Claude Tag ties both tool access and visibility to the place where you tag Claude.